After a developer at a bookkeeping startup points her invoice-reconciliation bot at `claude-opus-5-6` in place of Claude Sonnet 5.5, every request succeeds, yet she wonders whether the model is still working as hard. Her requests have never said how much effort to spend.

The Messages API's effort setting explains the difference. Claude Opus 5.6 defaults to `medium`, while Claude Opus 5, 4.8, 4.7, 4.6, 4.5, Claude Sonnet 5.5 and Claude Sonnet 5 default to `high`. A request that leaves effort out therefore runs one level lower after the move. She can test several levels, or keep the old one by setting `output_config.effort`:

```json
{
  "model": "claude-opus-5-6",
  "max_tokens": 4096,
  "output_config": { "effort": "high" },
  "messages": [{ "role": "user", "content": "..." }]
}
```

The field is `outputConfig.effort` in the Java and PHP SDKs and `OutputConfig.Effort` in C# and Go.